While tuning prompts for a discharge-letter generator, a developer finds it quicker to try variations in the Claude Console interface than to run a script. Her admin turned on HIPAA readiness from the Console's own settings, so she assumes that typing patient notes there is fine.

The Console plays two separate roles here. Enabling HIPAA readiness from Claude Console settings is supported. Processing protected health information (PHI, meaning individually identifiable health information) through the Console interface is not covered by HIPAA readiness.

She can keep iterating in the Console with notes that contain no PHI. Any test that uses real patient notes belongs in requests to the Claude API (`api.anthropic.com`), using features eligible under her organization's signed Business Associate Agreement.